`web_fetch_20260209`, `web_fetch_20260309` and `web_fetch_20260318` are versions of Claude's web fetch tool that use dynamic filtering, in which Claude writes and runs code to filter fetched content before it reaches the context window. For that reason, `web_fetch_20260209` and later versions are not eligible by default for Legacy ZDR or EFS ZDR (ZDR means zero data retention). Adding `"allowed_callers": ["direct"]` to the tool switches dynamic filtering off:

```json
{
  "type": "web_fetch_20260309",
  "name": "web_fetch",
  "allowed_callers": ["direct"]
}
```